Midway through a running Claude Managed Agents session, you may decide that a vaulted environment-variable secret should no longer be substituted into request bodies. Updating the credential does this, and the new setting applies from the session's next operation. There is no need to restate the header setting, since an update merges field by field and leaves unnamed fields alone. Send `{"body": false}` as the credential's `injection_location`, and `header` stays unchanged.